# Build-Time Checklist: Plex, Epicor Kinetic and Tulip

This checklist applies the guidance of `known-systems.md`, the systems reference of the `custom-connector` skill in Anthropic's Claude for Manufacturing plugin, to three products rated Tier 3 on the skill's access ladder.

1. **Read the row as a head start.** Plex, which covers both ERP and MES, is Tier 3 with a REST API and is usually straightforward because it is cloud-native. Epicor Kinetic is Tier 3 with a REST API. Tulip is Tier 3 with an API available.

2. **Re-verify before building.** The file warns that the landscape moves quickly, so a system at Tier 3 last quarter may be at Tier 1 now.

3. **Run the Tier 1 and Tier 2 search in `access-ladder.md`.** The registry never replaces that search, and any vendor or community MCP (Model Context Protocol) server that it finds outranks the written tier.

4. **Evaluate a "Tier 2 seen" entry instead of trusting it.** Epicor Kinetic has one, a CData community MCP. It requires a paid CData JDBC driver, runs over local `stdio`, and has to be assessed with the Tier 2 checklist.

5. **Check the license for ERP API access.** Most of the listed ERPs (SAP S/4HANA and ECC, Infor M3, Infor CloudSuite/LN, Epicor Kinetic, Plex, Global Shop, JobBoss and E2) have REST or OData APIs, and SAP exposes OData services and the BTP layer. Access is sometimes a separately priced license tier.

6. **Confirm which MES is in use.** Besides Tulip and Plex MES, plants run Aegis, Critical Manufacturing and much homegrown software. Cloud products have APIs. A homegrown MES usually means a database or an export, is rated Tier 4 or 7, and has only one reliable source of truth, the customer's own developer.